**Pull request review: prompt change for a retail support agent on Claude Sonnet 5**

*The change.* The author adds a rule to the agent's prompt so that it transfers a customer to a human only on request. The description reports that the few failing conversations the author looked at now pass, and it claims a lower cost per conversation.

*Comment 1: the evidence covers only the targeted cases.* Anthropic tried the same kind of edit on the tau2-bench retail benchmark on September 6, 2026, with Claude Sonnet 5 at `low` effort. It repaired the 3 cases it aimed at and broke 10 others with a generic "say what you can and can't do" template. The score was 71.9%, and the edit was reverted. Please run the whole evaluation set.

*Comment 2: two good runs would not settle it.* In the same search, an edit that looked up a customer's orders after login instead of asking for an order ID scored 79.8% on two runs, then 74.3% on three fresh ones. An accuracy edit in a second search fell from 79.8% to 73.7%. Unchanged starting configurations differed by up to 5 tasks in 57 between runs.

*Comment 3: the cost claim needs a mechanism.* In that first search the savings came from effort and model choice. Prompt edits altered behavior without a lasting gain, since cost per task on that workload depended on the number of turns and the cached prefix re-read on each turn.

*Requested approach.* Apply the rule used by the Claude API skill's `hillclimb` command: one change per round, a run of the full set, and acceptance only if the number moved and the usage data shows the predicted mechanism. It stops after three consecutive rounds without a gain and confirms the winner on fresh runs.